Before asking his team to watch a recorded session, a solutions architect at an insurer wants to know whether it offers practical guidance or only one company's story. The on-demand NBIM webinar with Anthropic and AWS offers both. Anthropic lists three things that viewers learn. The first is a real-world customer story featuring Norges Bank Investment Management (NBIM). The second is what Anthropic and AWS are seeing in FSI, the financial services industry, and the urgency around AI, including the business impact of financial services use cases. The third is practical implementation frameworks and resources. The webinar also explores market trends shaping the future of AI in financial services and includes live demonstrations of the technologies involved.